The Google Docs, Google Sheets, and Google Slides connectors are separate from Claude's Google Drive connector, and they are what Claude uses to edit a Google Doc, Sheet, or Slides file. You connect the one you need from the Connectors directory at claude.ai/customize/connectors. The Google Drive connector covers other work, such as searching Drive, reading files, and creating them.